Puzzle designers at an escape-room company noticed something odd in their agent's history view. Prop-inventory answers sent by the app get a time stamp immediately, while typed instructions show none for a while.

Both behaviors are normal in Claude Managed Agents (beta). Every event in a session's history has a `processed_at` timestamp, set when the event finishes processing. An event you send, such as `user.message`, has an empty `processed_at` (`null`, or `None` in Python) while it is queued behind earlier events.

Three event types are exceptions: `user.define_outcome`, `user.custom_tool_result`, and `user.tool_result`. They are processed on receipt and echoed back with `processed_at` already populated. The inventory answers are `user.custom_tool_result` events, which explains their instant stamps. The history view can label an unstamped message as queued and expect the value once processing finishes.